# What governs a smart reports delegate's view in Claude Enterprise

Smart reports show how an organization uses Claude. They are available on Claude Enterprise plans, except for organizations using customer-managed encryption keys (CMEK), a HIPAA configuration, or a hybrid deployment, and they are unavailable for Claude Code where the organization uses zero data retention. A delegate is a member who runs these reports without being an admin. Three separate controls determine what a delegate can reach.

The first is the **Smart Reports delegated admin** permission. It normally comes from the automatic **Smart Reports delegates** role, but an organization can place it in one of its own roles instead. In **Organization settings > Roles** it sits under **Product controls**. Losing it has a broad effect: a former delegate who no longer holds the permission is unable to open smart reports, even the ones they ran. Reports they had already downloaded are left unaffected.

The second is the scope, which is the set of groups, departments, or cost centers the person may report on. A role containing the permission is not sufficient without it, since each person needs a scope of their own.

The third is an organization setting named **Allow attribution to individual users**. It is off by default. While it is off, a delegate cannot see individual users' names or emails, and the attributed view, which shows user emails and session IDs, doesn't appear. Whether the setting is on or off, smart reports aren't designed for evaluating individual performance or making employment decisions and should not be used for either purpose.